Small business owners switch tools constantly, so a skill that depends on a connector to one of those tools can break silently once access is lost. A fallback path keeps it working, as in this reply:

```
No connector for your carrier portal. Forward me the monthly statement and
I'll do the rest — same output, one extra step.
```

Assuming the connector will be there is the mistake that `gotchas.md`, a reference file of the build-agent skill in Anthropic's Small Business plugin, labels "no fallback."